A 413 from `POST /v1/organizations/plugin_marketplaces/validate_archive` means the uploaded `.zip` exceeded 32 MB. The same endpoint returns 400 when the file part has no filename, when a second archive part is present, or when any extra form field is sent. To avoid these, a Claude Enterprise caller uploads one DEFLATE- or STORE-compressed zip of the marketplace directory, with contents at the root or wrapped in one folder like a Git host's download. Validate Plugin Marketplace Archive in the Plugins API expects that file in the form-data part named `archive`.

```bash
curl https://api.anthropic.com/v1/organizations/plugin_marketplaces/validate_archive \
    -H 'Content-Type: multipart/form-data' \
    -H 'anthropic-version: 2026-10-21' \
    -H "Authorization: Bearer $ANTHROPIC_API_KEY" \
    -F 'archive=@/path/to/archive'
```